# Design note: a nightly batch submitter for the Claude API

**Goal.** A nightly job submits prompts as one Message Batch, a group of Messages API requests created with `POST /v1/messages/batches`, and records what a later job needs to collect the results.

**Request.** The job follows the Claude API's curl form, with a JSON content type, the version header and the API key as a bearer token:

```bash
curl https://api.anthropic.com/v1/messages/batches \
    -H 'Content-Type: application/json' \
    -H 'anthropic-version: 2026-10-21' \
    -H "Authorization: Bearer $ANTHROPIC_API_KEY" \
    -d '{"requests": [{"custom_id": "my-custom-id-1", "params": {"max_tokens": 1024, "messages": [{"content": "Hello, world", "role": "user"}], "model": "claude-opus-5-5"}}]}'
```

**On success.** The job stores the batch `id`. The `results_url` field is specified only once processing ends, so it is not relied on at submission time. In the documented Claude API example, its form is `https://api.anthropic.com/v1/messages/batches/{batch id}/results`, which for batch `msgbatch_013Zva2CMHLNnXjNJJKqJ2EF` gives `https://api.anthropic.com/v1/messages/batches/msgbatch_013Zva2CMHLNnXjNJJKqJ2EF/results`.

**On HTTP 400.** The alert includes `error.details.error_code`, because this endpoint has four codes under that one status:

- `claude_code_key_creator_not_member`
- `cmek_key_disabled`
- `organization_on_hold`
- `workspace_human_review_disabled`

**Workspace choice.** The job runs in a Workspace with Human Review on. A response of `workspace_human_review_disabled` means that Human Review is off in the request's Workspace and that batch creation is unavailable there. The alert for that code tells the operator to switch to a Workspace where Human Review is on.